Error codes such as `access_denied` and `server_error`, which `auth.claude.com` adds to your redirect URI in Claude Platform OAuth (beta), are standard values. They come from the same specification that defines the authorization code flow the service runs and the token endpoint where your back end exchanges a code. That specification is OAuth 2.0, published as RFC 6749. One redirect error, `user_profile_already_linked`, falls outside it.